**Q: We run a marketplace, and the first thing I need is an assistant for our sellers, not for buyers. Can the Claude for commerce plugin start me there? I'd also like to see what it intends before it writes files.**

Yes on both counts. In Claude Code, with the Claude for commerce plugin installed, run:

```
/scaffold-commerce-agent
```

The command opens with an interview about your stack and then plays the plan back to you. After that it scaffolds on the blueprint's reference packages. It can produce a shopping agent (the one customers use inside your app), a merchant agent, or both. You want the merchant agent, which serves the people running the store, whether they are a business's own operations staff or the sellers on its platform.